A stall, in hill-climbing a Claude-powered app on an eval, includes the situation where no single failure behavior loses enough score to clear the eval's noise floor, so even a full fix would be invisible. The loop responds by categorizing the remaining failures and does not inflate the change to make it look measurable. That round's status message offers the user more reps (repeat runs of each case) or more cases, because those are what lower the noise floor.